Protected resource metadata, defined by MCP authorization, determines which authorization server receives a Claude Managed Agents workload authorization grant (a short-lived JWT identifying an agent, in beta and available by request). Anthropic discovers your token endpoint through the MCP authorization metadata. Where the protected resource metadata lists several authorization servers, Anthropic uses the first one.